**Worked example: passing a Claude project thread to a friend**

Dana subscribes to Claude on the Max plan and keeps a personal project for planning a kitchen renovation. One thread in that project, which includes an attachment, works through several layout ideas. She wants her friend Luis to read it.

*Can Dana share it?* Yes. The Claude changelog announced on November 13, 2026 that threads from a personal project can be shared by link. The feature is in beta, and Max is one of the two plans named for it; Pro is the other.

*Could Luis read the thread before she shares it?* No. Each thread remains private until its owner shares it, so the layout thread becomes readable to Luis only after Dana shares the link. Her other threads in the same project, which she hasn't shared, stay private.

*What does Luis need in order to open the link?* He has to be signed in. That requirement applies to anyone who opens the link.

*What can Luis do once the thread is open?* He can read it, and that is all a viewer of a shared thread can do.

*Will he see the attachment?* No. Viewers of a shared thread can't see attachments, so the one in Dana's thread is not visible to Luis through the link, although he can read the thread it belongs to.